Tomasz, a backend developer packaging his company's ticketing tools for Claude, likes tidy repositories. He saw the hidden `.claude-plugin/` folder and moved everything into it: the manifest, the skills, the commands, and the server configuration.

That layout is wrong for a Claude plugin. Only the manifest, `plugin.json`, goes inside `.claude-plugin/`. Everything else, such as `skills/`, `commands/`, and `.mcp.json`, belongs at the plugin's top level:

```
ticketing/
  .claude-plugin/
    plugin.json
  skills/
  commands/
  .mcp.json
```

The opposite cleanup would also cause trouble. If Tomasz moved `plugin.json` up to the root and deleted the hidden folder, he couldn't publish, because Anthropic's directory accepts a plugin only with its manifest at `.claude-plugin/plugin.json`. He moves the component directories and `.mcp.json` back up a level and leaves the manifest where it was.